**I attached the advisor tool so my cheaper model could consult Opus, and my scores didn't move. Doesn't it get used automatically?**

Not necessarily. The advisor tool lets an executor (the model doing the task) consult another model, but adding it doesn't guarantee a call. Anthropic saw this on GPQA Diamond, a 198-question benchmark, with the tool added and no prompt asking for consultations. Neither Claude Haiku 5.5 nor Claude Sonnet 5.5, each at default effort, called its Claude Opus 5.5 advisor on any question.

The pairings scored 0.5 points (Haiku 5.5) and 1.0 points (Sonnet 5.5) above the executor alone, and both gaps were within run-to-run noise. Check whether your executor is calling the advisor at all, and whether your prompt asks it to.